**Sorting tools by who writes the schema and who runs the call**

Two questions place a Claude API tool in its group. The first asks where the call runs. If Anthropic's infrastructure executes it and you write no handler code, it is a server tool. If your application executes it, the second question asks who wrote the schema. A schema published by Anthropic marks an Anthropic-schema client tool, such as the memory tool. A schema that you authored marks one of your own tools, such as a `get_weather` function.